# Field guide to the five starting points of a Claude Enterprise MCP tunnel

Open **Organization settings > Tunnels** in claude.ai and select the tunnel. Its page identifies the starting point, which matters because steps written for a different one can cut the tunnel off. Migration is due when the tunnel isn't on a supported release or needs a later one.

**Release 3.0.0 or later.** Signs: a **Connect tokens** section, with neither a **Beta** badge nor a **Beta token**. Path: the ordinary upgrade to a new release.

**Research preview without access.** Signs: no **Connect tokens** section and no banner. The organization lacks access to MCP tunnels. Path: ask the account team for access, and then look at the page again.

**Chart 2 or the preview Compose file.** Sign: the banner "This is a beta tunnel". The install runs Helm chart 2 or earlier, or the research preview's Docker Compose file. Path: replace the tunnel with a new one.

**An alpha chart.** Signs: "Use connect tokens for this tunnel" or a **Beta token**, with a `3.0.0-alpha` release of the chart installed. Path: the separate alpha-release upgrade.

**A former alpha.** Signs: identical to the alpha entry, but the install already runs release 3.0.0 or later after an upgrade from alpha. Path: the ordinary upgrade.

The last two entries look the same on the page, so the installed release tells them apart. For the last three entries, decide by the banner or token and disregard the badge.

A **Beta** badge, a **Beta token** or a missing **Connect tokens** section marks a research preview tunnel. Work through the research-preview upgrade checks before upgrading such a tunnel.